Anthropic's article "Building agents: When to fold subagents into your main agent loop" lists three ways to reduce subagents while evolving toward a single agent loop: merging domain subagents, calling them as tools, or replacing them with skills and tools. For merging, it advises building a small end-to-end eval before the first merge, then folding in by shared context, beginning with the subagents that have the most use. Specialists are merge candidates when they chain on each other's output, touch the same data, or are often called together.